**Authenticating a request for a tenant's RBAC Groups**

To authenticate a command-line request for the RBAC Groups of a Claude Enterprise organization, put the API key after the word `Bearer` in the `Authorization` header. Double quotes around that header let the shell expand `$ANTHROPIC_API_KEY`.

```bash
curl https://api.anthropic.com/v1/organizations/rbac_groups -H 'anthropic-version: 2026-10-21' -H "Authorization: Bearer $ANTHROPIC_API_KEY"
```

This is a call to the Claude API's List RBAC Groups endpoint, `GET /v1/organizations/rbac_groups`. Organizations outside Claude Enterprise do not have the RBAC Groups API.